Per-group rows of chat project usage can add up to more than the organization's total. Someone who held two RBAC groups during the same UTC day, even briefly, counts toward both, so the groups overlap instead of dividing users exclusively. This happens in the Claude API when a Claude Enterprise organization calls Get Chat Project Usage (`GET /v1/organizations/analytics/apps/chat/projects`) with a `read:analytics` key and groups by the `rbac_group_id` dimension.

```
group_by[]=rbac_group_id
```